**Q: Context is filling up mid-conversation. Is there any way to shrink what's already been sent without losing Claude's earlier reasoning?**

Let the server do it. On models with preserved thinking, such as Claude Fable 5.2 and Opus 5.5, the Claude API checks thinking blocks against the conversation as you sent it. Two server-side mechanisms reduce old content without counting as edits:

- context editing, which covers tool-result clearing and thinking clearing
- server-side compaction, which summarizes the earlier conversation

Trimming in your own code is different. If the client shortens an old tool result or removes a document before resending, the history no longer matches the record in later thinking blocks, and that reasoning is dropped (`drop_block`) or the request fails (`error`).